Release 3.0.0 is the dividing line for how you obtain the certificate authority (CA) fingerprint of an MCP tunnel in Claude Enterprise. On any release before 3.0.0, ask your Anthropic account team for the fingerprint, and revoke no certificate until you have it. The fingerprint is the value that shows which CA under **Certificates** on the tunnel's page belongs to an install.